The 512-token tier is the lowest minimum cacheable prompt length on Claude Platform, that is, the shortest prompt that prompt caching will store. It covers Claude Opus 5.6, 5.5 and 5; Claude Sonnet 5.6 and 5.5; Claude Haiku 5.5; Claude Fable 5.2, 5.1 and 5; and Claude Mythos 5.2, 5.1 and 5. Claude Sonnet 5 falls outside the tier and requires 1,024 tokens. Amazon Bedrock documents its minimums separately.